`/commercial-legal:amendment-history` is the command that runs the amendment-history skill of the commercial-legal plugin in Anthropic's claude-for-legal repository. It can take one or more files as arguments (the base agreement plus each amendment), pasted agreement and amendment text, or `--provision <clause name>` to trace one clause.

```
/commercial-legal:amendment-history acme-msa.pdf amendment-1.pdf amendment-2.pdf
```

```
/commercial-legal:amendment-history --provision indemnity
```

```
/commercial-legal:amendment-history
[paste agreement and amendment text]
```